Over many weeks, a real estate agent sent Claude instructions from her phone between showings, and Claude worked on her laptop at the office. She assumes that whatever Claude remembered from that arrangement will follow her automatically to wherever she works with Claude next.

That assumption is wrong. She was using Dispatch, the limited beta phone-to-computer feature associated with Claude Cowork, and it has been retired. Her Dispatch memory doesn't move unless she chooses to move it. Waiting won't carry it over, because the move depends on her decision.

If she wants to keep that memory, she should open "What happened to Dispatch in Claude Cowork" at https://support.claude.com/en/articles/13947068, the Claude support article that explains how. The same condition applies to her Dispatch chats, so she can deal with both while she is there.